The reconciliation skill in Anthropic's finance plugin offers example dollar thresholds for escalating reconciling items, the open differences found in an account reconciliation. An individual item over $10,000 goes to supervisor review. An individual item over $50,000 goes to controller review, and so do total reconciling items over $100,000. The skill marks these figures as illustrative and says each organization should set its escalation triggers from its own materiality level and risk appetite.